**Q: We already build on Bedrock in AWS Regions. My understanding is that an on-premises AI Factory gets new Claude models at the same time the Regions do, with the same APIs. Is that accurate?**

A: That is what Anthropic said. With Claude via AWS AI Factories, where Claude runs in the customer's own data center on a deployment AWS operates, new models will be available in the customer's AI Factory when they launch in AWS Regions. Anthropic also said they will come with the same Amazon Bedrock capabilities and APIs. One qualification from the same announcement applies to a particular family: access to Claude Fable models will vary by geography.